# Pre-merge checklist for a multi-tool Claude agent loop in Python

Use these five checks on a hand-written agentic loop built with the Anthropic Python SDK, meaning a loop that runs the tools Claude requests and feeds the results back. The reference is the multi-tool loop from Anthropic's tutorial, where `tools` holds the definitions, `messages` the running history and `run_tool` your own executor.

```python
while response.stop_reason == "tool_use":
    tool_results = []
    for block in response.content:
        if block.type == "tool_use":
            result = run_tool(block.name, block.input)
            tool_results.append({
                "type": "tool_result",
                "tool_use_id": block.id,
                "content": json.dumps(result),
            })

    messages.append({"role": "assistant", "content": response.content})
    messages.append({"role": "user", "content": tool_results})

    response = client.messages.create(
        model="claude-opus-5-6",
        max_tokens=1024,
        tools=tools,
        messages=messages,
    )

final_text = next(block for block in response.content if block.type == "text")
print(final_text.text)
```

1. **Is every `tool_use` block handled?** With several independent calls to make, `claude-opus-5-6` might place more than one such block in a single response. The code has to walk all of `response.content` rather than stop at the first match.
2. **Do the results share one message?** Each call contributes one `tool_result` to `tool_results`, and the whole list becomes the `content` of one `"user"` message.
3. **Does Claude's turn enter the history first?** The complete `response.content` is appended under the `"assistant"` role, and the results come after it.
4. **Is the number of passes left open?** The count follows from how Claude splits up the task, and it could be one or several. No constant in the code needs to predict it.
5. **Is the answer picked by type?** After the loop, the text for the user is the `.text` of the first block whose `type` is `"text"` in the last response.

A missing `tool_choice` argument is not a defect here. The tutorial's multi-tool loop leaves it out.